**Q: How do I get a newer Claude Code CLI into my Claude Agent SDK container? And I auto-merge patch bumps since those never break anything. Fine here?**

Update the SDK package. The native Claude Code binary that the TypeScript and Python Agent SDKs bundle for most installs is pinned to the SDK package version, so an SDK update is how the CLI gets updated.

Your assumption about patches doesn't hold for these packages, because patch releases can include breaking changes. Review the changelog before each update, whatever the size of the version bump. The TypeScript changelog is in the `anthropics/claude-agent-sdk-typescript` repository on GitHub, and the Python one is in `anthropics/claude-agent-sdk-python`.